`extra.sendNotification` is the server-side call named for the progress widget in the `build-mcp-app` skill, part of the `mcp-server-dev` plugin in anthropics/claude-plugins-official. That widget is a progress bar for long-running jobs, and the MCP server emits progress for it with the method `notifications/progress`. The skill's widget-templates reference refers readers to `apps-sdk-messages.md` for more on this call.

```
extra.sendNotification({ method: "notifications/progress", ... })
```